Just before his first commit, Omar, a student building a Claude Code plugin for his robotics club, notices that his configuration contains a pasted access key and an unencrypted address. His README says nothing about setup.

All three points appear in the best practices of the mcp-integration skill, which belongs to the plugin-dev plugin in anthropics/claude-plugins-official and covers Model Context Protocol (MCP) servers. The skill says to use secure connections (HTTPS or WSS) instead of HTTP, never to commit credentials to git, and to document both the required environment variables and the setup.

Omar changes the address to match the skill's approved form:

```json
✅ "url": "https://mcp.example.com/sse"
❌ "url": "http://mcp.example.com/sse"
```

He replaces the pasted key with an environment variable reference such as `${API_TOKEN}`, and names that variable in the README without including its value, since the skill also says not to share tokens in documentation.